**Telling when a dream started, ended or was archived**

Three RFC 3339 times record the history of a dream, the Claude API's beta job for reorganizing a memory store from past sessions. The newest-first order of dream lists comes from the creation time in `created_at`. The moment of reaching `completed`, `failed`, or `canceled` is stored in `ended_at`, which stays `null` during `pending` and `running`. Archiving fills in `archived_at`, otherwise `null`. All three belong to the object marked `type: "dream"`, whose unique `id` begins with `drm_`.